**What goes inside `schedule` on a deployment in the Anthropic Terraform provider?**

The schedule of an `anthropic_beta_deployment` is optional, but once you write a `schedule` block it requires a `cron` attribute. Inside `schedule.cron` you supply two inputs: `expression`, the cron pattern, and `timezone`, an IANA timezone identifier.

```terraform
schedule = {
  cron = {
    expression = "0 9 * * 1-5"
    timezone   = "America/Los_Angeles"
  }
}
```

The same object also exposes two read-only attributes that you read rather than set. `last_run_at` gives the start time of the most recent scheduled run, and `upcoming_runs_at` lists timestamps of upcoming cron occurrences.